Email Design & Copy - Automations.app, a plugin in the Claude marketplace on claude.com, supports two ways of working. It can prepare custom HTML for Poptin, and it can also serve as a standalone pack for producing email design and copy drafts. Its listing offers these as alternatives, so preparing HTML for Poptin is one option rather than the only use.